A count of 117 tools, organized into 16 modules, appears on the Claude marketplace listing for a plugin that controls Palo Alto Networks PA-Series firewalls and Panorama. Coverage runs from security policies, NAT and objects to VPN, logs, WildFire, GlobalProtect and decryption, among other areas. The plugin described by those numbers is PanOS MCP.